**Q: I'm less interested in a particular product and more in understanding AI generally, like what it can and can't do. Does Claude Academy have anything for that?**

The group to browse is "Become AI fluent". Two courses there match your description by title. "AI capabilities and limitations" has 13 lessons and is listed at 3.5 hr. "AI Fluency: Framework and foundations" has 14 lessons and is listed at 4 hr. Each one includes 1 quiz and offers a completion badge. Since your question is about what AI can and can't do, "AI capabilities and limitations" is the closer fit by name. Taking both Claude Academy courses comes to 7.5 hr of listed time.